**Two consecutive responses above 51,000 input tokens**

Just 290 output tokens came with 51,744 input tokens, 52,034 in all, in one Claude API response from `claude-sonnet-4-6`. The response after it was as heavy on input, at 52,533 tokens. Both figures were recorded under regular tool calling, after the expense records of eight engineers had been returned to the model, in the Claude Cookbook's Python tutorial on Programmatic Tool Calling (November 24, 2025). The turn with the 290-token output was the budget check, in which the model called the mock tool `get_custom_budget`.